Customer-managed encryption keys (CMEK) affect how you obtain proof of accepting Anthropic's Business Associate Agreement (BAA) on Claude Models on Google Cloud (Anthropic managed). Anthropic normally emails a record of acceptance, but it might not do so if any workspace in the organization has such a key. In that case, accept the agreement and then download the BAA from the **HIPAA compliance** card in the Claude Console.